Alarms that lead nowhere have worn down Ingrid, who builds a content management tool. Her previous scanner flagged a rendering function every week, although a sanitizer in another file cleans each value before it arrives there.

The security-guidance plugin for Claude Code has a layer built for such cases. When Claude runs `git commit` or `git push` through its Bash tool, the plugin starts an agentic review in the background. The reviewer reads surrounding code, including callers, sanitizers, and related files, to decide whether a finding is real before reporting it. That extra context keeps false positives low on patterns that look dangerous in isolation but are safe in her codebase.

Ingrid needs a git repository and Python 3.10 or later for the agentic form, and she has to let Claude make the commit, since commits from her own shell are not reviewed.